**We want one agent definition but different AWS permissions for different runs. Must we clone the agent for each role? This is Claude Managed Agents on Amazon Bedrock, and some runs use a coordinator.**

No cloning is needed. The agent's `execution_identity` field names the IAM role that its sessions run as by default, but a session can name another role, and the session then runs as that one.

The coordinator case has a catch. When a coordinator's session involves subagents, those subagents run as the session's role. The role set on a subagent's own agent definition doesn't apply inside that session. So the role that the coordinator's session runs as is the one whose permissions matter for subagent work as well. Claude Managed Agents is available in beta on Amazon Bedrock.